`input_tokens`, the value returned by Claude's token counting endpoint, can quantify the effect of a model migration on your own workload. Count one request under your current model, count the identical request under the target model, and compare the results. In the Anthropic Python SDK:

```python
import anthropic

client = anthropic.Anthropic()
messages = [{"role": "user", "content": "Summarize our refund policy for new staff."}]

for model_id in ["claude-opus-4-6", "claude-fable-5-2"]:
    response = client.messages.count_tokens(model=model_id, messages=messages)
    print(model_id, response.json())
```

Each call counts under the tokenizer of the model it names, so the gap between the printed values is the tokenizer difference for that request.